An operations lead at a marketing agency tallies, in a shared note, which connectors staff want in Claude and who asked. A developer is replacing the note with a triage board.

For a Claude Enterprise organization, the Admin API's Connectors API holds this data:

```text
GET /v1/organizations/connector_requests
GET /v1/organizations/connector_requests/{directory_connector_id}
GET /v1/organizations/connector_requests/{directory_connector_id}/requesters
```

The first two paths give one entry per connector that current members asked for, with who decided and a status of `pending`, `approved`, or `denied`. These map onto the board's cards and columns. The `requesters` path gives one entry for each time a current member asked, which suits a card's detail view. Fill `{directory_connector_id}` from a request's `directory_connector.id`.

The API is in beta, requires `anthropic-beta: ce-connectors-2026-09-16`, and isn't available with HIPAA readiness enabled. A Compliance Access Key with `read:compliance_org_data` can read it while the Compliance API is on.